Before a Claude API product can charge usage to a customer's Claude Platform organization, the customer has to agree to the link. Two roles in the customer's organization can give that approval: Admin and Billing. Someone with either role approves on an Anthropic-hosted page. This is the approval step for linked billing, a feature in beta as of Anthropic's November 17, 2026 announcement.